**Which value wins when an eval case sets a field twice**

A `claude plugin eval` case (Claude Code v2.1.269 or later) can define the same setting in two files. For a field such as `runs` or `max_turns`, the value that takes effect is the one in `prompt.md` frontmatter, not the one in `case.yaml`. Tool removals behave differently: names from both files are merged into one list, which makes `disallowed_tools` the single exception. Graders, the pass/fail checks on Claude's output, accumulate too, with those in `case.yaml` first and the `graders/*.md` files following. The prompt itself comes from the `prompt.md` body.